**Making Terraform use one Claude credential whatever the shell exports**

To keep a developer's shell from deciding which identity the Anthropic Terraform provider uses, name the credential in the provider block. The provider takes the first credential it finds, and it looks in the block before anywhere else. Left to the environment, `ANTHROPIC_API_KEY` comes ahead of `ANTHROPIC_AUTH_TOKEN`, followed by the `ANTHROPIC_PROFILE` profile, the federation environment variables, and finally the active profile. The block arguments that bypass that sequence are `profile`, `api_key`, and `auth_token`.

```hcl
provider "anthropic" {
  organization_id = "00000000-0000-0000-0000-000000000000"
  profile         = "work"
}
```